**Were the published advisor prompts the exact ones benchmarked?**

*I'm citing the gains in a design review and want to be precise.*

Not word for word. Both figures for the Claude API's advisor tool (beta), in which an executor model consults a stronger advisor model, come from close variants of the published system prompt blocks. That covers the roughly 7.5 percentage point pass-rate gain for the Claude Haiku 4.5 coding block on an internal coding benchmark, and the roughly 7 to 10 point gain for the Opus checkpoint block on under-calling tasks.

Each block has a Hard rule requiring an advisor call before the first write, edit, or state-changing bash call. Its read-only carve-out was added to both blocks after measurement:

```text
Read-only orientation commands (ls, cat, grep, find) are not state-changing.
```

In your review, attribute the numbers to variants without that carve-out.